**Slack voice clip support in Claude Tag**

Voice clip support for Claude in Slack was a Claude Tag addition in the Claude Code 2.1.300 release on October 14, 2026. It works through Slack's transcript: Claude reads the transcript of a clip when Slack has one. The feature therefore carries a condition, which is that Slack itself has a transcript for the clip in question.